**Q: I hooked up the Zoom plugin's Raw Audio Capture code for Windows and expected a recording for each speaker. Where does `OnUserAudio` save them?**

It saves nothing. In this Zoom Video SDK example from Anthropic's knowledge-work-plugins repository, `AudioCapture::OnUserAudio` handles per-user audio, the separate stream for each participant. It returns if either the audio pointer or the user pointer is null. Otherwise it only prints the user's name from `user->getUserName()` with `std::wcout`. A comment notes that the method could write separate files per user, but that code isn't included. This is the whole method:

```cpp
void AudioCapture::OnUserAudio(AudioRawData* data, IZoomVideoSDKUser* user) {
    if (!data || !user) return;
    
    // Process per-user audio
    // Could write to separate files per user
    std::wcout << L"Audio from: " << user->getUserName() << std::endl;
}
```